**We still run some traffic on `claude-sonnet-4-6` and `claude-haiku-4-5-20251001`. Are structured outputs only for the newest Claude models?**

They aren't. Both of those models support Claude's structured outputs feature, which makes responses follow a JSON schema. Grouped by family, the supported models are:

- **Fable:** `claude-fable-5-2`, `claude-fable-5-1`, `claude-fable-5`
- **Mythos:** `claude-mythos-5-2`, `claude-mythos-5-1`, `claude-mythos-5`, `claude-mythos-preview`
- **Opus:** `claude-opus-5-6`, `claude-opus-5-5`, `claude-opus-5`, `claude-opus-4-8`, `claude-opus-4-7`, `claude-opus-4-6`, `claude-opus-4-5-20251101`
- **Sonnet:** `claude-sonnet-5-6`, `claude-sonnet-5-5`, `claude-sonnet-5`, `claude-sonnet-4-6`
- **Haiku:** `claude-haiku-5-5`, `claude-haiku-4-5-20251001`

That makes twenty models in total. Two of the IDs, `claude-opus-4-5-20251101` and `claude-haiku-4-5-20251001`, include a date suffix, while the other eighteen do not.